**`sandbox_egress_restricted` (Update Federation Rule)**

`sandbox_egress_restricted` is an error code that the Claude API's Update Federation Rule endpoint, `POST /v1/organizations/federation_rules/{federation_rule_id}`, can return. It comes with HTTP status 403 and appears as the value of `error.details.error_code` in the response body. The endpoint, which partially updates a workload identity federation rule, can also return the general HTTP errors that apply to any method.